**Q: I have several add-ins sideloaded. If I use the claude-for-msft-365-install helper to clear the stale Claude for Office one, the others stay put, correct?**

Correct. The plugin's helper scripts, `scripts/clear-addin-cache.sh` for macOS and `scripts/clear-addin-cache.ps1` for Windows, target only the one add-in `<Id>` you give them when clearing a stale sideloaded manifest. Other add-ins are never affected. The macOS script removes files directly with `rm`, and the Windows script edits the registry directly. Neither shells out to `office-addin-dev-settings`. The plugin's `debug` command gives the reason for avoiding that tool: "its removal path has burned us on customer calls".